**Q: npm package name for Anthropic's TypeScript agent SDK? And the install command?**

The package is `@anthropic-ai/claude-agent-sdk`. Install it with:

```sh
npm install @anthropic-ai/claude-agent-sdk
```

This is the TypeScript edition of the Claude Agent SDK, Anthropic's library for programmatically building AI agents with Claude Code's capabilities, such as understanding codebases, editing files, and running commands. Include the `@anthropic-ai/` scope when you type the name, because it is part of the package name. The listed Node.js version is 18+, so check your runtime before installing. If you were searching for the "Claude Code SDK", that product is now named the Claude Agent SDK.